# Worked example: reading `authorization_basis` on a credential creation event

When a Claude Code agent proxy credential is created, the Compliance API feed (`GET /v1/compliance/activities`) returns a `ccr_agent_proxy_credential_created` activity. Its optional `authorization_basis` object explains how the actor was allowed to create the credential. Consider this value:

```json
{
  "slack_channel_id": "C01ABC...",
  "slack_team_id": "T01ABC...",
  "slack_enterprise_id": "",
  "via_entitlement_leg": true,
  "via_full_manage": false,
  "via_account_assignment": false,
  "granting_role_ids": ["rbac_role_01HX..."]
}
```

The three Slack fields locate the binding of the credential's agent proxy profile: channel `C01ABC...` in workspace `T01ABC...`. The empty `slack_enterprise_id` shows that the workspace is outside any Enterprise Grid organization; a Grid workspace would have a value like `E01ABC...`.

`via_full_manage` is false, so the actor did not hold the organization-wide Claude Tag management permission and was authorized for this channel instead. Two routes lead to channel-level authority: the per-channel `claude_tag_channel:manage` permission, or a direct channel-manager assignment.

`via_account_assignment` settles which route applied. It is false here, which rules out a direct assignment by an owner or admin. Had it been true, `via_full_manage` and `via_entitlement_leg` would both be false and `granting_role_ids` would be empty. Events recorded before direct assignments existed omit the field, and its absence counts as false.

`via_entitlement_leg` is true, meaning that the permission came from a custom role assigned in Roles & permissions. A built-in Owner or Admin role would produce false. Finally, `granting_role_ids` names the custom role that granted `claude_tag_channel:manage`. That list is empty whenever `via_full_manage` or `via_account_assignment` is true.